An operations engineer sends a helper to dig through server logs in Claude Code while she reviews an incident timeline. The helper keeps stopping to ask about commands she would refuse anyway, and she clicks "no" each time.

Setting `permissionMode: dontAsk` on that custom subagent does the refusing for her:

```yaml
---
name: log-digger
description: Searches logs for error patterns
permissionMode: dontAsk
---
```

In `dontAsk` mode, Claude Code auto-denies calls that would show a permission prompt. Most calls she has already allowed still run, so the subagent can continue with those. The denial isn't absolute, because a mod she installed can still approve some of the calls that would otherwise be denied.

The value is ignored when the main conversation is in `bypassPermissions`, `acceptEdits` or auto mode, since the subagent then runs in that same mode.